**Pinegap (Claude marketplace plugin)**

Pinegap is an equity research platform listed as a plugin in the Claude marketplace. Its page, at claude.com/marketplace/plugins/pinegap, describes it as an "AI-powered Equity Research Platform" and carries an "Add to Claude" link, which opens in a new tab. The same page names the audience as buy-side equity analysts and portfolio managers and lists the tools that the plugin provides.